To try out all the tools of a hotel group's reservations MCP server, Devika planned to borrow a production agent and pile extra permissions onto it for an afternoon. She needs something that can call everything.

In a Keycloak realm that accepts the workload authorization grants signed by a self-hosted Claude Managed Agents deployment, each agent has its own Keycloak user. A test agent is added like any other. Create a user with no group, assign roles on the **Role mapping** tab, and link the provider on the **Identity provider links** tab, with the agent ID as **Username** and the grant's `sub` as **User ID**. The difference is that this user gets the role of every scope.

That breadth is a risk: whoever can start the test agent's sessions has every scope. Devika deletes the user after any round of testing.